**Checking or cancelling a batch Scribe job**

To find out the status of a batch Scribe job in the Zoom AI Services API, send a GET request:

```
GET /aiservices/scribe/jobs/{jobId}
```

To cancel a batch job, use DELETE on that same path:

```
DELETE /aiservices/scribe/jobs/{jobId}
```

The Zoom plugin, a partner-built Claude plugin in Anthropic's knowledge-work-plugins repository, inventories the status call as "Get Batch Job Status" with operation ID `getBatchJobStatus`, and the cancel call as "Cancel Batch Job" with operation ID `cancelBatchJob`.